**Q: Constructor args for the commerce-agents `ShoppingAgent`?**

In anthropics/commerce-agents, `ShoppingAgent` from `shopping_agent_runtime` takes `backend` (your deployment's `StorefrontBackend`), `skills_dir` (the path to the skills directory) and `config` (a `ShoppingAgentConfig`). Two more arguments are optional: `memory_store`, a `commerce_common.memory.MemoryStore`, and `client`, which `docs/deployment.md` describes.

```python
from pathlib import Path

from shopping_agent import ShoppingAgentConfig
from shopping_agent_runtime import ShoppingAgent

agent = ShoppingAgent(
    backend=your_backend,                       # your StorefrontBackend
    skills_dir=Path("shopping-agent/skills"),
    config=ShoppingAgentConfig(brand_name="Your Store"),
    memory_store=your_store,                    # optional
    client=your_client,                         # optional
)
```

Note the imports: `ShoppingAgentConfig` comes from the `shopping_agent` package, while `ShoppingAgent` comes from `shopping_agent_runtime`. In this example the config sets `brand_name` to "Your Store".